**I thought `speed: "fast"` was the way to get fast mode everywhere. Is that true for Claude Fable 5.2 on Google Cloud and Microsoft Foundry?**

On Google Cloud, yes. Claude Fable 5.2 takes the same `speed: "fast"` setting on Claude Models on Google Cloud (Anthropic managed) and on Claude Models on Google Cloud (Google managed). For the Google managed option, Google Cloud sets the prices.

Microsoft Foundry works differently. Fast mode for Claude Fable 5.2 is supported there for deployments hosted on Anthropic, and it has a model ID of its own. Send your requests to a `claude-fable-5-2-fast` deployment, and leave `speed` out of the request.